Approximately 80% automation, from preparation through contract generation to write-back into the ERP (enterprise resource planning system), took one month off a retailer's annual supplier negotiations. These figures appear in Anthropic's case study on Duvo, the startup whose Claude-based agents handle procurement and supply chain processes. The retailer that saw the shorter negotiation cycle was Rohlik Group.